**`adaptive` and `enabled` thinking in the beta Messages API**

In the beta Messages API (`POST /v1/messages`), `thinking: {"type": "adaptive"}` lets Claude decide when to think and how much. `thinking: {"type": "enabled"}` is manual extended thinking, and it requires `budget_tokens`, the number of tokens Claude can use for internal reasoning. That budget must be at least 1,024 and less than `max_tokens`. Thinking tokens count toward the `max_tokens` limit. Which of these types is accepted depends on the model.

```json
"max_tokens": 4096,
"thinking": {"type": "enabled", "budget_tokens": 2048}
```